**On-call runbook: sorting 400 errors after an upgrade from Claude Fable 5.1 to Claude Fable 5.2**

Three of the breaking changes in Claude Fable 5.2 surface as 400 responses. Work through them in order.

**1. Does the message say `The block is bound to a different conversation`?**
The request failed the prefix check. Some content ahead of a thinking block (a block of the model's reasoning) was modified after the model wrote that block. Claude Mythos 5.2 returns the same error. To restore service while the edit is found, send the `thinking-binding-controls-2026-08-01` beta header and add this setting to the request:

```json
{
  "thinking": {
    "block_binding": {
      "prefix_mismatch_behavior": "drop_block"
    }
  }
}
```

The API then discards the affected blocks and carries on. Open a ticket to fix the edit and remove the setting, since dropped blocks can increase output tokens.

**2. Does the request declare a `computer_20251124` tool?**
Claude Fable 5.2 rejects this earlier computer use tool with `invalid_request_error` on all platforms other than Amazon Bedrock. Migrate to the `computer_toolset_20260801` toolset. A Bedrock deployment that still works is expected behavior.

**3. Does the request use the advisor tool (beta)?**
That tool pairs the executor, the model handling the request, with an advisor model. A Claude Fable 5.2 executor takes only Claude Fable 5.2 or Claude Mythos 5.2 as advisor, and an advisor left on Claude Fable 5.1 returns `invalid_request_error`. Set the tool definition's `model` to `claude-fable-5-2` or `claude-mythos-5-2`. Apply the change to new conversations, because it edits `tools` and would trigger case 1 wherever earlier thinking blocks are sent back.